`ElicitRequestURLParams` describes URL-mode elicitation in the Model Context Protocol (MCP), where a server's `elicitation/create` request directs the user to a URL to provide information. The 2026-07-28 specification's example of eliciting sensitive data asks for an API key. It sets `mode` to `"url"`, gives the address to visit in `url`, and uses `message` to tell the user why the step is needed.

```json
{
  "mode": "url",
  "url": "https://mcp.example.com/ui/set_api_key",
  "message": "Please provide your API key to continue."
}
```